# How to get the assistant-ui × Claude Managed Agents quickstart running

These steps apply to `managed-agents/assistant-ui` in anthropics/claude-quickstarts, a Next.js chat app backed by Managed Agents sessions.

**1. Check versions.** You need Node 22+ and `@anthropic-ai/sdk` 1.0 or later. You also need `@assistant-ui/react` 0.14.27 or later, which supplies the `defineToolkit`/`Tools` API and approvals on `useExternalStoreRuntime`.

**2. Use the right references.** If Claude is helping you set up or debug, the project's CLAUDE.md has it invoke the `/claude-api` skill before anything else. That skill is the source of truth for every SDK call in `app/api/` and every field in `agents/` and `environments/`. Field names should not be guessed, because the beta surface moves. Claude then reads `./skill.md` and takes you through its Setup checklist one step at a time, turning to its Gotchas and debugging table when something is off.

**3. Provision once.**

```
ant apply --yes agents environments
```

This provisions the agent and the environment into `claude-lock.json`. It needs ant 2.0 or later, plus either `ant auth login` or an exported `ANTHROPIC_API_KEY`. The command does not read `.env`. The `--yes` flag is present because Claude has no terminal for the command's prompt.

**4. Start the app.**

```
npm run dev
```

The app serves on http://localhost:3000 and binds localhost only.

**5. Learn the checks.** `npm run typecheck` runs `tsc --noEmit`. `npm run lint` runs eslint, which deliberately ignores the copy-in `components/`. `npm test` runs the golden-turn test for the reducer, the code that turns session events into messages, and you should run it whenever the event mapping changes.